When an incident response agent is allowed to change configuration files and restart Docker services, its writes can be validated in code. One Claude Cookbooks example does this with PreToolUse safety hooks, which check write operations against things like pool size ranges and the sanity of a config. The agent also verifies the fixes it applies. That combination of write access and validating hooks is taught in the Site Reliability Agent, numbered 03 among the Claude Agent SDK recipes.